**Enable GitHub integration** is a button that can appear under the GitHub table on Claude's **Organization settings > Git providers** page, the page used to link GitHub for Claude Tag. Its presence means the GitHub connector is off for the Claude organization, and for that reason no accounts to link are listed. Clicking the button turns the connector on.